**Review Checklist: Text Boxes on a Pitch Deck Slide**

A reviewer can test the text boxes of a PowerPoint slide against formatting-standards.md, the reference file in the pitch-deck skill of the Pitch Agent plugin in Anthropic's anthropics/financial-services repository. The file's guidance is meant to be adapted to the template in use.

**Position**
- Boxes stacked vertically share the same left margin position and box width, and their bullet indentation and text start position match.
- Boxes placed side by side share the same top position and internal padding. Their heights match where the content allows.

**Bullets within one box or section**
- One bullet symbol runs throughout the box, unless the bullets are intentionally differentiated.
- Every primary bullet sits at the same indent level.
- Bullet size is uniform, and so is the spacing between bullet and text.
- Bullet text at the same level has the same font size.

**Type size** (typical ranges in points, adjusted to template specifications)
- The slide title is bold at 40-48 pt.
- A subtitle or definition is bold at 18-22 pt.
- Section headers are regular at 14-16 pt.
- Body text and bullets are regular at 12-14 pt.

**Density**
- A content box holds no more than 6-7 bullets, a limit that is adjusted based on the space available.
- No bullet point runs longer than 2 lines.
- Examples in parentheses appear on the same line as the bullet or indented below it.
- Line breaks are adjusted to remove orphan words, which are single words left on a new line.